A venture investor advises several young companies and is asked whether an AI teammate in Slack should be rolled out everywhere or kept to a narrow job. She wants to know which peers have tried it and how widely.

"The Claude Tag guide for startups", published by Anthropic on November 13, 2026, features eight startups: Kikoff, NavigateAI, Campfire, Flagler Health, Moritz, Orderful, Valence and Descript. Claude Tag is used by adding @Claude to Slack channels, and the guide compares the companies across five use cases: on call, thread to PR (pull request), company brain, self-serve data and routine reporting.

Both approaches to rollout appear among the eight. Some had added Claude to nearly every channel, while others had focused deeply on one or two specific use cases. The investor can tell her founders that the interviewed companies took either route.